A subagent in a Claude Managed Agents multiagent session (beta) can have a tool call refused and carry on working while the session-level stream, called the primary thread, shows nothing about it. To see the event and its error tool result, read the stream of that subagent's own session thread, the only stream that carries them. This is what happens when the server denies the call under the `auto` permission policy.